**Can Claude Code write a commit for my staged changes from a one-liner? And do I have to allow `git diff` too so it can see what I staged?**

It can, and you only need to allow the commit itself. Run Claude Code non-interactively with a single `git commit` rule:

```bash
claude -p "Look at my staged changes and create an appropriate commit" \
  --allowedTools "Bash(git commit *)"
```

No extra rule is required for viewing the changes, because `git diff --staged` is a read-only command and Claude can run it without an `--allowedTools` entry. The `Bash(git commit *)` rule is what lets the `git commit` call go through. Keep the space before the `*`, since `Bash(git commit*)` would also match `git commit-tree`.